If a Linked billing app in the Claude Platform OAuth beta isn't ready to publish, two prerequisites are worth a look. One concerns hostnames: take the homepage's hostname, drop any leading `www.`, and confirm that every redirect URI uses that name or one of its subdomains. Exceptions exist for local addresses such as `localhost`, and for cases where domains your organization already proved cover the homepage and all non-local redirect URIs. The other prerequisite blocks publishing for as long as it's missing: client authentication must be set up.